**Bundles in Claude Tag after a disconnect**

Bundles in Claude Tag belong to the Claude organization, not to any Slack workspace. When a workspace is disconnected, the bundles stay available to add to other workspaces and channels. Only their bindings to the deleted workspace and its channels are removed, as part of the deletion of that workspace's Claude data, which can't be undone.